**Q: My resume is a doc in Google Drive. I assume I have to export it to PDF and upload it before Claude can look at it?**

No export is needed. Toggle on the Google Drive integration in Claude, and Claude can read the resume straight from Drive. That replaces the step of saving it as a PDF and uploading the file.

The integration has to be switched on for Claude to get access, so do that before asking for the analysis. Once it's on, you can, for example, paste links to the jobs you're targeting and ask Claude to compare your resume against them for skill gaps and next steps.